**Q: Claude's thinking step is just internal scratch work, so it's free, right? I was planning to turn extended thinking on for every request.**

It isn't free. Extended thinking, the feature that lets Claude reason through a problem before answering, has two costs. You are charged for all tokens generated during the thinking phase, and the extra processing time increases response latency, so your users wait longer. In return, the feature significantly improves Claude's ability to handle complex tasks with greater accuracy. The Claude Academy course "Claude with Google Cloud's Vertex AI" treats this as a trade-off: enable extended thinking where the improved intelligence justifies the extra cost and wait time, and let your prompt evaluations show you where that is.